A Claude API request can have Claude run code in its sandbox and still cost nothing beyond standard tokens. This happens when `web_search_20260209`, `web_fetch_20260209`, or a later version of either tool is part of that request. Code that Claude runs on its own is then uncharged, as is the code used to filter web results (dynamic filtering). The condition is evaluated per request: with neither web search nor web fetch present, the code execution tool's standard pricing applies.